Database connection strings in self-hosted Claude Managed Agents must follow several rules for the server to start after an upgrade, whichever release you come from. The host must be named in the string, in its PostgreSQL service file, or in `PGHOST`. Give a single port or one port for each host. The username can't contain `:`. Configure TLS with `sslmode` instead of `ssl`. Delete `channel_binding=require` if the login uses a token or any other method besides a SCRAM password.